A Message Batches API batch on Claude Platform holds up to 100,000 requests or 256 MB. The first limit counts the Messages API requests in the batch, and the second measures its size. A job that exceeds either one has to be split across several batches. Staying under the request count is not enough when the size passes 256 MB, and a small size doesn't permit more than 100,000 requests.